A developer who wants a live progress indicator for an agent in Claude Managed Agents should read the agent's session events. The Messages API approach of setting `display` to `"titles"` doesn't carry over, since `display` lives inside the `thinking` field and agents lack that field. The feature tied to that value, thinking titles, streams brief descriptions of Claude's current work during reasoning. It is a beta offered on the Messages API alone.